Tracing an answer back to where it came from is possible when Claude works with a field service company's records: the answer can name the precise record, standard operating procedure (SOP) or document page behind it and link to that item's home platform. This is the claim made in the marketplace listing for the Motherboard connector, which says every answer given through it can carry such a citation and a link back to Motherboard.